The `issuer` value in your authorization server metadata should stay fixed once your connector supports Enterprise Managed Auth, the Claude Team and Enterprise feature that connects users without OAuth consent. Don't change it later, not even by a trailing slash. A change stops Claude-issued sign-ins for customers who are already set up. Claude-issued sign-ins are those in which Claude itself issues and signs the identity assertion, the JWT presented to your authorization server.